**Briefing: the Grafana Cloud plugin in the Claude plugin marketplace**

Grafana Cloud is one of the plugins listed in the Claude plugin marketplace on claude.com, at the address https://claude.com/marketplace/plugins/grafana-cloud-mcp. Its listing sums it up in one line: "Hosted MCP server for AI-assisted Grafana Cloud observability — no local installation required."

That line makes three claims. The first concerns what the plugin is, namely an MCP (Model Context Protocol) server. The second concerns its purpose, which is observability work on Grafana Cloud carried out with AI assistance. The third concerns where it runs: the server is hosted, so the listing says that a local installation is not needed.

Under the heading "What's included", the listing names one item, `grafana-cloud-mcp-tools`. This component is meant to help with connecting to the Grafana Cloud MCP server and with using it effectively. Two kinds of use are named for it:

- asking Grafana Assistant questions in natural language
- running observability investigations

The description of `grafana-cloud-mcp-tools` also says which topics it covers. Setup comes first and OAuth authorization second, and further topics follow those two. The listing page carries an "Add to Claude" link, which opens in a new tab.